Rent is due soon at Samir's physical therapy clinic, and he isn't sure the cash will be there. Some invoices are still unpaid, a few supplier bills are close, and he wants to know whether the clinic is actually making money or just staying busy.

The Intuit QuickBooks Plugin for Claude can analyze three things that bear on this: profitability, cash flow and balance sheet health. It also shows who owes the business money and which bills are coming due. Samir can ask Claude which customers still owe the clinic and which bills are next, then ask for an analysis of cash flow and profitability. The listing describes this as turning business financial data into "clear, actionable insights."